# Annotated reading: `take_finished` in Anthropic's Python async tool loop

Claude's async tools, available on models that support them, let an application answer a slow call with a running result and send the final result later through the Messages API. This helper produces those final results. `running` maps each `tool_use_id` to a future, and `packages` maps the same ID to a package name.

```python
def take_finished(seconds: float) -> list[ToolResultBlockParam]:
    futures.wait(running.values(), timeout=seconds, return_when=futures.FIRST_COMPLETED)
    results: list[ToolResultBlockParam] = []
    for tool_use_id, future in list(running.items()):
        if not future.done():
            continue
        del running[tool_use_id]
        package = packages.pop(tool_use_id)
        error = future.exception()
        if error is None:
            results.append(
                {
                    "type": "tool_result",
                    "tool_use_id": tool_use_id,
                    "content": future.result(),
                }
            )
        else:
            results.append(
                {
                    "type": "tool_result",
                    "tool_use_id": tool_use_id,
                    "content": f"{package}: {type(error).__name__}: {error}",
                    "status": "failed",
                }
            )
    return results
```

**The first line** blocks until one running call finishes or `seconds` have passed, whichever comes first.

**The `done()` check** skips unfinished calls. They stay in both dictionaries and keep running. Every future that is done gets a result, even though the wait ends at the first one.

**`del` and `pop`** remove a finished call from tracking. The dictionary key becomes the result's `tool_use_id`, which matches the ID on the running result sent earlier for that call.

**The success branch** passes `future.result()` on as content. When the tool returns real output, such as the text of a test run, that output is untrusted, and its angle brackets should be escaped before it reaches Claude. The example marks the tool function `run_tests` as the place to do that.

**The error branch** reports the exception from `future.exception()` with `"status": "failed"`. For the package `api`, a `ValueError("bad path")` would give the content `api: ValueError: bad path`.